**Empty messages clutter my transcript UI, so I planned to hide them. Any reason not to, for Compliance API local sessions?**

Show them with their reason instead. A message whose `provenance.type` is `content_unavailable` has an empty `content` array, but it stands for a record that is present and unavailable, not missing. Its `provenance.reason` explains the gap: `not_captured` (no content is available for the turn), `client_aborted` (the client disconnected or canceled before the response completed), `retention_elapsed` (the content aged past retention) or `oversize` (one message exceeded the per-message size bound). A fifth value, `cmek_key_revoked`, is reserved and not currently returned.

Give your renderer a generic fallback label too, because it should tolerate `provenance` types and reasons that it doesn't recognize.